The founder of a startup building an implantable sensor has finished a draft trial protocol and tells his team that the paperwork for the FDA is done. His operations lead doubts that one document covers everything.

She is right, and the template he used says so. The clinical trial protocol template in the clinical-trial-protocol skill of Anthropic's anthropics/healthcare repository warns that it is just one piece of the information required for an Investigational New Drug (IND) or Investigational Device Exemption (IDE) submission.

For complete details, the template points to two parts of the Code of Federal Regulations (CFR). IND submissions are covered by 21 CFR Part 312: Investigational New Drug Application. IDE submissions are covered by 21 CFR Part 812: Investigational Device Exemptions. For an IDE submission on the sensor, the founder's next reading is Part 812.